# How to prepare for a run of /metrics-review

The metrics-review skill belongs to the Product Management plugin in Anthropic's anthropics/knowledge-work-plugins repository. It reviews product metrics, finds trends and surfaces actionable insights.

**1. Install the plugin.**

```
claude plugin marketplace add anthropics/knowledge-work-plugins
claude plugin install product-management@knowledge-work-plugins
```

**2. Invoke the skill.** The form is `/metrics-review $ARGUMENTS`, with a time period or metric focus as the argument.

**3. Check whether an analytics tool is connected.** The skill uses the placeholder `~~product analytics` for such a tool. With one connected, Claude is told to pull the key metrics for the period, comparison data (the previous period, the same period last year, and targets), and segment breakdowns if they are available. Without one, Claude is told to ask you for the metrics and their values, which you can paste as a table, share as a screenshot or describe, along with comparison data and context on recent launches, incidents or seasonality.

**4. Have answers ready for four questions.** The skill has Claude ask which period to review (last week, last month or last quarter), which metrics to focus on or whether to cover the full product metrics suite, which targets or goals to compare against, and whether known events such as launches, outages, marketing campaigns or seasonality might explain changes.

**5. Know your metrics hierarchy.** The review is organized in three levels: a North Star metric at the top, L1 health indicators (acquisition, activation, engagement, retention, revenue, satisfaction) beneath it, and L2 diagnostic metrics for drill-down. If you have not defined this hierarchy, the skill instructs Claude to help you identify your North Star and key L1 metrics before going further.